**On-call chat log: a certificate nobody recognizes on an MCP tunnel**

The channel belongs to a team operating an MCP tunnel in Claude Enterprise. CA means certificate authority, against which Anthropic verifies the proxy's server certificate.

**Priya:** There's a CA on the tunnel's page in Organization settings > Tunnels that I don't know. My inbox has nothing about it.

**Tomás:** It wouldn't. Anthropic doesn't email about CA changes. An added CA appears on that page and, if it's turned on, in the Compliance API. Keep in mind that both of those records come to us through Anthropic's content delivery network (CDN).

**Priya:** The Compliance API shows `tunnel_token_minted`, then `tunnel_certificate_added`. Which kind of token was created?

**Tomás:** The activity name won't say. Creating a connect token or a setup token both log as `tunnel_token_minted`, and revoking either logs as `tunnel_token_revoked`.

**Priya:** A `tunnel_token_revoked` follows soon after. So if that token added the CA, we're fine now?

**Tomás:** No. The CA outlives the token that added it. Trust ends only when an Owner revokes the CA itself.

**Priya:** I'll ask an Owner to revoke it right away.

**Tomás:** Do it with them through "Revoke an unused certificate". That procedure first rules out an old CA that one of our installs is still serving.

**Priya:** And if no install serves it and nobody claims it?

**Tomás:** Then we also run the response to a compromised MCP tunnel. The Owner revoking the CA doesn't excuse us from that step.